An admin switching off the MCP connector for an organization and a Model Context Protocol (MCP) server timing out are different causes, yet Claude Managed Agents (beta) reports them under one error type. Network errors and non-authentication HTTP failures fall under it as well, since they also mean the server could not be reached. In each case the session emits a `session.error` event whose type is `mcp_connection_failed_error`.